Volume lifetime on Kubernetes follows a short rule in self-hosted Claude Managed Agents. Each session has its own volume at `/workspace`, the agent's working directory, and that volume stays until one of two things happens: the session ends, or the session passes an idle limit that you set. A sandbox stopping because the session went idle doesn't by itself remove the volume, and the next sandbox finds the same files.